**Giving self-hosted agents Python or Git on Kubernetes**

Suppose your agents need Git or Python, which the published Alpine Linux sandbox image for Claude Managed Agents (beta) doesn't list among its tools. With the `cma-sandboxes` Helm chart, agents can't install packages during a session, so the tools go in at build time:

1. At the release's tag of the `anthropics/anthropic-cli` repository, build both images.
2. Push the two to your registry under the names `cma-dispatcher` and `cma-sandbox`, using the chart's version as the tag.
3. Set the chart's `image.registry` value to your registry.

If you pin digests, take them from your own builds.